**What happens when "Allow attribution to individual users" is on**

Turning on "Allow attribution to individual users" doesn't display names automatically in Claude Enterprise smart reports. Drilldowns into sessions still show "User" by default. What changes is that the person viewing the report gets an in-report control to reveal member names and session IDs. Each reveal is logged. Smart reports should not be used for evaluating individual performance or making employment decisions.